Looking over a filled equipment rental form, a construction foreman notices that the site address has an old street number and that one box should have been left empty. He wants to fix both without starting over. With the `/pdf-viewer:fill-form` command from the PDF Viewer plugin, in Anthropic's knowledge-work-plugins repository, there are two ways to correct mistakes.

He can work directly in the viewer, where a user can edit or clear any field and can always drag and edit fields. He can also tell Claude the right street number and ask it to run `fill_form`, the action that writes values into fields, again with new values. Easy correction is one of the reasons the command gives for using it instead of programmatic form filling.